**The turn span closed, but the agent wasn't finished**

*We fire an "agent done" alert whenever an OpenTelemetry turn span ends. In Claude Managed Agents sessions with async tools, it sometimes fires at `requires_action`, and then another turn span follows. What's going on?*

A turn span measures one period of the `running` status, not necessarily the whole turn. If the turn goes idle at `requires_action`, that period is over, and the turn ends up with more than one turn span. The end of a turn span therefore doesn't prove that the turn has ended, and your alert shouldn't treat it that way.

The span of a call that the API runs is a child of the turn span in which the call runs. Claude Managed Agents is in beta (header `managed-agents-2026-04-01`).